Closing a month without a working Xero connection takes two exported reports, since one does not contain the other. The business owner is asked for the month's Profit and Loss report and for the Account Transactions report covering that same period with all accounts selected. Claude is instructed to make this request by month-end-prep, a skill in Anthropic's Small Business plugin, and only when Xero is not connected or not authorised through any entry.